**The model picker in Claude Desktop is blank. Where do I look?**

*I'm new to this. We just pointed Claude Desktop on third-party (3P) at our LLM gateway, and the dropdown for choosing a model shows nothing at all. What should I check?*

Look at two things: what your gateway returns for `GET /v1/models`, and the `inferenceModels` list in your Claude Desktop configuration. When `/v1/models` can't be reached or answers with an error, the model picker falls back to the `inferenceModels` list. If that list has no entries, the picker has none either. A failing `/v1/models` endpoint combined with an empty `inferenceModels` list therefore gives you exactly this blank dropdown. Check the same two places when the picker works but some models are missing from it.